An address like `https://gitlab.com/group/project` shows the form required for scanning a GitLab, Azure DevOps or Bitbucket repository: https, all lower case, and free of any port, query, password or user name. Alongside the address goes an auth token with read access to that repository. Entering the two together is how a repository on a Git provider other than GitHub is opened to Claude Security, Claude's vulnerability scanning beta for Enterprise plans.